**From message JSON to downloaded content: what's the rule?**

*I have the Compliance API's `chat_messages` for a conversation and want everything attached to it on disk. Is there one download endpoint for all of it?*

Each array on a message has a content endpoint that goes with it, so the array that listed an entry tells you where to send the request. The identifier to pass also depends on the array:

| Array | Identifier to pass |
|---|---|
| `files` | `id` |
| `generated_files` | `id` |
| `artifacts` | `version_id` |

Queue each download as a pair of array name and identifier, so that the origin isn't lost. Treat the IDs as opaque strings, and skip any array that is `null`. These endpoints serve Claude Enterprise organizations and need a Compliance Access Key with `read:compliance_user_data`.